**Q: Got a `capp_` ID for one of our Slack Bundles. What's the Python call to see its plugins?**

Pass that Claude Tag Bundle ID to `retrieve` in the Anthropic Python SDK, then loop over `plugin_ids` on the result:

```python
client = anthropic.Anthropic()

result = client.beta.organization.claude_tag.bundles.plugins.retrieve(
    "capp_011CZkZjLP1cWxj5EtMmdgbq"
)

for plugin_id in result.plugin_ids:
    print(plugin_id)
```

A Bundle gives Claude tools in the Slack channels and workspaces it's attached to, and each printed value identifies a plugin on its list. Set `ANTHROPIC_API_KEY` to an Enterprise Admin API key with the `read:claude_tag` scope. Some IDs may belong to plugins that don't load, such as deleted ones. The Claude Tag API is in beta, for Claude Enterprise organizations only.